# Decision guide: does an AWS role connection fit your Claude Tag setup?

Claude Tag can reach AWS through an AWS role connection or an AWS SigV4 credential. With a role connection, Claude signs in to an IAM role using a short-lived identity token and calls AWS with the role's permissions, and no access key is stored in Claude. The SigV4 credential is the stored-key alternative. In both cases Claude calls AWS with `curl`, an AWS SDK, or the AWS CLI.

Work through these questions before choosing the role connection.

**Do you want to avoid storing an access key in Claude?** The role connection is the option that does this. You create an IAM identity provider and a role in AWS, and the role's trust policy decides which tokens to accept.

**Which AWS partition holds the role?** Only the standard partition works, with an ARN such as `arn:aws:iam::123456789012:role/ClaudeTag`. A role in AWS GovCloud (US) or AWS China can't be connected.

**Where will people ask Claude to use AWS?** Role connections are federated connections, which are limited to agent sessions, for example a Slack channel. They don't work in personal sessions. A direct message with `@Claude` is personal, because it runs under that person's own account.

**How will the role be shared across channels?** A role connection belongs to an access bundle and applies wherever that bundle applies. Each role gets one connection in one bundle. A second attempt in the **Cloud roles** section of the **Federated agent access** page produces "This role is already connected in the bundle", so choose the bundle with all the intended channels in mind.

Connecting the role requires an organization Owner, or an admin with full Claude Tag management permission.